MOLT fetch, replicator and verify are the subjects of the skills available to Claude Code users who are onboarding onto CockroachDB or carrying out a migration. They are grouped in a domain called onboarding and migrations, which sits beside others such as observability and diagnostics. The skills are delivered by the CockroachDB plugin for Claude Code, listed in the Claude plugin marketplace.